**What decides whether a developer can read an advisor's advice**

A developer watching a session's event stream may see one advisor's guidance as plain text and another advisor's guidance withheld. The difference comes from which model gives the advice. Anthropic has one policy on this question, and it covers both the Messages API advisor tool and the advisor roster entry in Claude Managed Agents, the beta enabled by `managed-agents-2026-04-01`. In Managed Agents, the advisor is the stronger model that the working model consults mid-turn, and readability of each consultation follows from how that policy treats the advisor model.